**Three kinds of guardrail for non-promptable offerings: a textbook passage**

Consider a gym chain's membership assistant built on the Claude API. Its system prompt says to answer only questions about memberships. That instruction helps, yet Claude Platform doesn't count an offering as non-promptable on the strength of a prompt. The limits must be enforced by the product, which has to narrow what end customers can send, what they can see, or both. The guardrails that achieve this divide into three groups.

*Guardrails that limit output* govern what reaches the customer. Since the gym's assistant replies in sentences, the fitting guardrail is to use sources that the chain controls. Claude answers only from the chain's own membership content, and the product checks every reply against that content with citations before showing it. One constraint shapes the design: a single request can't use both citations and structured outputs, the feature used in the other output guardrail to return values for code to look up.

*Guardrails that limit instructions* govern what can direct Claude. The chain writes the instructions itself and guards against hidden ones.

*Guardrails that keep limits working* support the first two groups. Screening is an example. A lightweight model inspects traffic in both directions, looking at the member's message and at Claude's reply, and the product declines anything outside the task. A member who asks the assistant to debug a script gets a refusal. This group also includes checking for workarounds, testing, monitoring and fixing gaps.